# Troubleshooting: Claude Code ignores the organization's connection or won't start

**Applies to:** Claude Code in the terminal, managed from the Enterprise Admin Console. The connection is the provider or gateway configured on the console's **Connection** page.

**Symptom:** A session runs on a provider other than the organization's, or Claude Code refuses to start.

**First step:** Read the startup message, or run `/status` if a session is open.

**Cause 1: the computer doesn't accept the organization's commands.** `/status` says that Claude Code `runs commands only from the organization whose commands ran here first`. The `hooks` and `statusLine` settings from the console's JSON don't apply on such a computer. When that JSON sets `hooks`, Claude Code also drops the connection at the next start. It then starts only if the developer or the computer sets a provider, and the message it shows gives the same cause.

**Cause 2: Claude Code can't use the gateway or base URL.** Two examples are a **Helper script** that is missing from the computer, and a gateway or Amazon Bedrock proxy whose sign-in flow is `broker` while browser sign-in hasn't been allowed. `/status` names the setting at fault. Install the script or allow browser sign-in, depending on which setting appears.

**What happens meanwhile in cause 2:** The session falls back to the provider and credentials set on the computer. Those can be the developer's personal Claude login or API key, and this holds even where `ANTHROPIC_BASE_URL` on the computer points to the organization's gateway. With no provider set anywhere on the computer, Claude Code doesn't start, and no prompts go to the Anthropic API under the developer's own login or key.